**Invisible edits between the app and the API**

Developers calling the Claude API through middleware cannot inspect or correct what that layer changes, so its rewrites can invalidate `thinking` blocks with no visible cause. Silent recovery adds to the problem: if the layer catches the preserved-thinking 400, removes thinking and retries, it should leave a log entry saying so. Strict option validation is another trap, as refusing unfamiliar keys prevents a caller from selecting `"drop_block"`. A well-behaved layer relays `anthropic-beta` and `thinking.block_binding` as given and returns `input_transformations`.